Privately written held-out cases get no exemption from record keeping during eval hill-climbing on a Claude app. If their score is going to be quoted to anyone, the raw results behind it must be saved in the same recorded structure as everything else. Printing the figure to a run log and citing it from there falls short. The required home for any reportable number is the per-round `vN/` layout, the directory that the `/claude-api hillclimb` loop writes for round N.